An empty string where an event ID was expected can break a dictionary lookup in a Claude Managed Agents (beta) client. It happens when an outcome, the task graded against a rubric, receives `user.interrupt` before the grader has started evaluating. The platform still emits `span.outcome_evaluation_end` with `result: "interrupted"`, but the reference to the start event is blank. The field that needs an emptiness check before any lookup is `outcome_evaluation_start_id`.